An owner who often shows up late, or a high-priority meeting, is a reason to give a Zoom bot more chances to join, while tests and short-lived meetings call for fewer. A long pre-join buffer justifies more time between chances, and a need for faster failure detection justifies less. In the Linux Meeting SDK bot guide of the partner-built Zoom plugin, the number of chances is `join_retry_attempts` (default 5) and the gap is `join_retry_interval_ms` (default 60000).